# The anatomy of a strict tool call

A tool call from Claude arrives as a `tool_use` block in the response content. Two fields in that block drive what an application does next: `name` selects the function to run, and `input` holds the arguments to pass to it. Strict tool use, a Claude API feature enabled with `strict: true` on a tool definition, constrains both fields.

The feature exists to enforce JSON Schema compliance on tool inputs. Parameters are validated against the tool's `input_schema`, so the developer's function receives arguments of the correct type.

Both guarantees share one condition, which is that the response's stop reason is `tool_use`. When it is:

- The `input` strictly follows the tool's `input_schema`.
- The `name` is always valid, meaning that it belongs to a tool provided in the request or to a server tool.

Consider a strict `get_weather` tool whose schema defines two string properties, `location` and `unit`, and lists only `location` under `required`. Asked "What's the weather like in San Francisco?", claude-opus-5-6 returns this block:

```json
{
  "type": "tool_use",
  "name": "get_weather",
  "input": {
    "location": "San Francisco, CA"
  }
}
```

The `unit` field is absent, and the call still conforms, because the schema never demanded it. Following a schema strictly means honoring what the schema says, and this schema says that `unit` is optional. In the Python SDK, the validated arguments are read from `response.content[x].input`, where `x` is the position of the `tool_use` block in the content list. The function behind the tool should therefore be ready to run without a `unit` value.